# Worked Example: Reading Losses Attributed to Price

This example applies the win/loss guidance of the competitive-brief skill in Anthropic's product-management plugin. The company and all figures are hypothetical.

A software vendor that charges per seat has records of 40 deals involving Competitor A, and it won 10 of them.

**Win rate.** The skill defines a competitive win rate as the percentage of deals involving a given competitor that you win. Here it is 10 out of 40, or 25%. The vendor repeats the calculation for every other competitor.

**Segmentation.** The skill says to segment by deal type: enterprise versus SMB, new versus expansion, and industry vertical. Split this way, most of the vendor's 30 losses turn out to be new SMB deals.

**Reasons.** The vendor identifies its top 3-5 reasons for wins and for losses, then sorts them as the skill directs. Features and quality are product reasons. Pricing, brand, relationship and timing are non-product reasons. The leading loss reason is pricing, a non-product reason.

**Interpretation.** According to the skill, the "pricing structure" pattern is not always about being cheaper, since a different model, such as per-seat versus usage-based, sometimes fits the buyer better. Competitor A bills by usage, so the vendor examines the model as well as the amount.

**Write-up.** The skill warns that pricing is hard to compare fairly, so the brief notes caveats on packaging, usage-based versus seat-based models and enterprise custom pricing. Competitive analysis also has a shelf life, so the brief carries a date and flags fast-changing areas.

**Follow-up.** The vendor keeps tracking win/loss reasons over time, as the skill advises, to see whether the patterns change.